**Q: I found a thread with a `workflow_run_id` in Claude Managed Agents and aimed `user.interrupt` at it. Nothing stopped. What did I get wrong?**

The request behaved as designed. In Claude Managed Agents (beta), `workflow_run_id` is set only on a workflow run's threads, and in a session with dynamic workflows, an interrupt that names a run's thread stops nothing.

Broadening the interrupt won't end the run either. A `user.interrupt` ends no workflow run, whether or not it includes `session_thread_id`.

Pending tool calls also differ by thread type. An interrupt closes the pending tool calls of other child threads, such as an ordinary subagent's, but you shouldn't rely on it to close those of a run's thread. Write your client so that it doesn't assume they were closed.